**Checking a channel's Claude Tag connections**

Claude Tag, the `@Claude` assistant in Slack, can report which connections a channel has. Connections are links to outside tools, such as an issue tracker or GitHub. To see them, post this message in the channel:

```text
@Claude what can you access from this channel?
```

If the reply shows that a connection the team needs is missing, an admin can add it to the channel.